**Where do error messages go when a command from Claude's bash tool prints some? Is there a separate result for the error stream?**

They travel with the normal output. After your application runs a command that Claude requested through the bash tool on the Claude API, it returns the command's output, stdout and stderr together, in a `tool_result` block. If a build prints progress to stdout and compiler errors to stderr, both belong in that one result.

Each tool call is one round trip. Once Claude has the result, it does one of two things: it requests another command in the same bash session with a new `tool_use` block, or it responds with text. Your loop should be ready for either outcome.